A freight-tracking company runs a Node service that feeds shipment lookups to a Claude agent. On flaky days a network error breaks the service's calls to the session, and retry wrappers are scattered around the code.

The reference custom tool loop for Claude Managed Agents (beta, TypeScript, `@anthropic-ai/sdk` 1.19.0 or later) sets retries once, on a derived client, and makes all its session calls through it:

```typescript
const sessions = client.withOptions({ maxRetries: 10 }).beta.sessions;

const stream = await sessions.events.stream(session.id); // live events
const current = await sessions.retrieve(session.id);     // status
for await (const event of sessions.events.list(session.id)) {
  console.log(event.type);                               // history
}
```

The fourth method, `sessions.events.send`, delivers tool results and approval decisions. All four take the session ID as their first argument, so the freight service needs only this `sessions` handle and the ID.